With SPIRE Server and Agent freshly installed for a parking operator's dispute-reply assistant, the developer hunts for the web address where outsiders can fetch the token signing keys. The default install has no such address.

The missing piece is the SPIRE OIDC Discovery Provider, a standalone helper that is not part of a default SPIRE install. It is deployed as a separate service alongside SPIRE Server. Once running, it publishes `/.well-known/openid-configuration` and a JWKS endpoint for the trust domain's JWT signing keys, which links the trust domain to standard OIDC. A JWT-SVID (the workload's signed JWT) then validates like any other OIDC token.

For Workload Identity Federation (WIF) to the Claude API in `discovery` mode, the provider must be deployed and publicly reachable. Its hostname goes under `domains`, agreeing with SPIRE Server's `jwt_issuer`:

```text oidc-discovery-provider.conf
domains = ["oidc-discovery.prod.example.com"]
```